**Reference: where Claude Code's extension settings live (2.1.154 and 2.1.157)**

Plugins, agents and MCP servers extend Claude Code, and two releases in late May 2026 changed which file, folder or variable controls each.

| Location | What changed | Release |
|---|---|---|
| `.claude/skills` | Plugins in these directories were loaded automatically, with no marketplace required. | 2.1.157, May 29, 2026 |
| `plugin.json` or a marketplace entry | A plugin could declare `defaultEnabled: false`. | 2.1.154, May 28, 2026 |
| `agent` field in `settings.json` | `claude agents` honored it for dispatched sessions. | 2.1.157, May 29, 2026 |
| Environment of a stdio MCP server subprocess | It received `CLAUDE_CODE_SESSION_ID` and `CLAUDECODE=1`. | 2.1.154, May 28, 2026 |

The first three rows each pair with a command. To put a new plugin in `.claude/skills`, 2.1.157 supplied `claude plugin init <name>`, which scaffolds it there. To turn on a plugin that declared itself off by default, users ran `/plugin` or `claude plugin enable`; a plugin that was a dependency of an enabled plugin was still enabled automatically. To replace the agent named in `settings.json`, the `--agent <name>` flag served as the override.

The fourth row needed no command, because Claude Code supplied both variables to the server process. Version 2.1.163 (June 4, 2026) later gave stdio MCP servers the same `CLAUDE_CODE_SESSION_ID` as hooks and Bash on `--resume`.

For interactive management, 2.1.157 taught `/plugin` to autocomplete its arguments, offering subcommands, installed plugin names, and plugins from known marketplaces.